**Keeping the automation next to the rest of the pipeline**

Kwame looks after builds and releases for a mobile game studio. He wants Claude Code to react whenever a teammate opens a pull request, and he also wants a timed weekly job. His team keeps its automation defined alongside the repository's workflow configuration, and he does not want these two jobs set up somewhere else.

Running Claude Code through GitHub Actions matches both wishes. With this option the work executes in the team's CI pipeline, not on anyone's laptop or in an open terminal session. It is the best choice among Claude Code's scheduling options for two kinds of task: those tied to repo events, such as opened PRs, and cron schedules that should live alongside the workflow config. Kwame's pull request reaction is the first kind and his weekly job is the second.